# Local testing and CI in anthropics/claude-cookbooks, compared

Contributions to the Claude Cookbooks repository (anthropics/claude-cookbooks on GitHub) are checked in two places: on the contributor's machine and in continuous integration (CI), which runs as GitHub Actions workflows. The repository's contributing guide describes both.

| | Local testing | CI/CD |
|---|---|---|
| How it starts | The contributor runs the commands | The workflows run automatically |
| Notebook checks | `uv run python scripts/validate_notebooks.py` checks all notebooks | Notebook structure is validated |
| Code checks | `uv run pre-commit run --all-files` runs pre-commit on all files | Code is linted with ruff |
| Notebook execution | An optional step before committing that requires an API key | Tested for maintainers |

The two commands in the local column make up the validation suite. Beyond the rows in the table, the GitHub Actions workflows also check links and have Claude review code and model usage, which brings their automatic tasks to five.

What CI does depends on who submits the work. Notebook execution testing is marked as being for maintainers, and external contributors get limited API testing. The guide gives conserving resources as the reason for that limit.

A contributor who executes a notebook locally needs an API key, and the guide's security rules apply to it: API keys and secrets are never committed, and sensitive data goes in environment variables. The guide shows this pattern for notebooks:

```python
import os
api_key = os.environ.get("ANTHROPIC_API_KEY")
```